Reviewing a student's write-up, a clinic director notices that a hearing has its date filled in while the deadline to answer a complaint shows only a placeholder. She asks whether something was missed.

Nothing was. The `/legal-clinic:client-intake` skill in Anthropic's claude-for-legal legal-clinic plugin separates stated dates from computed ones in the `due=` field of its `/legal-clinic:deadlines --add` blocks. Claude enters a date when the triggering document gives it, such as a hearing date on a summons, an ICE check-in date, or a renewal deadline on a protective order. When the date must be counted from a triggering event, or is jurisdictional (a response deadline, a statute of limitations, a notice window under a specific rule), the field stays as:

```
due=[VERIFY — student + supervisor compute]
```

The deadlines skill will not compute the date. The director and her student do the math and update the entry.